Admins who want to limit who can call on Claude have several controls. They can set a channel's profile to match its least-privileged member, switch the product off in particular channels, and, on Enterprise plans, use role-based access control (RBAC) to choose which members may invoke Claude at all. The default is open, because the identity Claude works under is the channel's: every member can tag it. These controls are part of Anthropic's Claude Tag.